Sofia's pull requests for a pricing engine stay open for a week and change a lot. A bug slipped in on the sixth commit, long after the first review, and she is also tired of closing old comment threads by hand once she has fixed them.

The "After every push" trigger of Code Review for Claude Code addresses both problems. It runs a review on every push to the PR branch, catching new issues as the pull request evolves, and Claude auto-resolves threads when previously flagged issues are fixed. The trade-off is cost: this trigger runs the most reviews and costs the most, billed through usage credits. It is set per repository in the Review Behavior dropdown. Code Review is available on Team and Enterprise plans, except for organizations with zero data retention enabled.